The contact-center/web skill of the partner-built Zoom plugin for Claude, which covers the Zoom Contact Center SDK for Web, is marked `user-invocable: false` in the frontmatter (the header block) of its SKILL.md file. That same block lists six trigger phrases:

```yaml
user-invocable: false
triggers:
  - "contact center web"
  - "zcc web sdk"
  - "getengagementcontext web"
  - "onengagementcontextchange"
  - "contact center smart embed"
  - "zcc-init-config-request"
```

The plugin is published in Anthropic's knowledge-work-plugins GitHub repository.